**Q: To check reproducibility in our Claude Science pilot, it's enough to have the same analyst re-run their work a few weeks later, isn't it?**

That is not the test Anthropic's Claude Science adoption roadmap describes, because the re-run has to be done by someone else. The procedure is to take an artifact produced in week one of the pilot, hand its provenance bundle to a different scientist in week four, and confirm that this person can re-run it cold.

The roadmap calls this reproducibility measure specific to Claude Science and tracks it as cold-reproduce rate. It sits beside two other pilot metrics, cycle time and keep-rate (how often a result is trusted without a manual re-run).